An independent investment advisor in a two-person practice keeps her clients' assets in custody with Schwab. She already uses Claude for other work and wonders whether it can draw on the account information she normally looks up on Schwab's advisor site.

The Claude marketplace lists a connector for this purpose, named Schwab Advisor Services. It lets advisors who custody with Schwab Advisor Services connect Schwab Advisor Center® information to Claude. Two conditions define who it is meant for. The advisor must custody with Schwab Advisor Services, and the listing marks the connector "For professional use only." She meets both. The listing carries an Add to Claude link, but her firm also has to go through activation, which begins by contacting Schwab and requires a firm principal's approval.